A founder who does her own books tells Claude to close an invoice against a crypto payment, then sees a separate question about changing the payment's dollar value. She thought her request already covered that. The tres-invoice-bill-matching skill in the TRES Finance plugin for Claude Code tells Claude never to run `setManualFiatValue`, the TRES mutation that sets a sub-transaction's fiat value, without a clear yes.

The rule holds even when the original request implied "close the invoice". The skill's reason is that fiat alignment, which moves the payment's `fiatValue` to the invoice or bill's `origAmount`, is a separate write and needs its own consent. The founder can answer no. In that case the match between the payment and the invoice still proceeds, but the invoice may stay partially paid, and the same applies to a bill.